**When can a Ruby program stop reading a Managed Agents stream?**

Two situations justify leaving `stream.each` on a Claude Managed Agents (beta) session. One is that the session went idle for any reason other than needing something from you, which the code tests by comparing `stop_reason.type` with `:requires_action`. The other is that the session was terminated, with no further test needed. Those situations arrive as `:"session.status_idle"` and `:"session.status_terminated"` events respectively.

```ruby
stream.each do |event|
  break if event.type == :"session.status_terminated"
  break if event.type == :"session.status_idle" &&
           event.stop_reason.type != :requires_action
end
```